**How the API renews an expired access token, and how to rotate the refresh token**

When an OAuth access token for an MCP server expires, the API gets a new one using the refresh token stored on the vault credential. Because that token is write-only and kept out of Terraform state, replacing it takes two edits: the token itself and its version number. In `anthropic_beta_vault_credential`, a resource of the Anthropic Terraform provider, these are the sensitive `refresh_token_wo` and its companion `refresh_token_wo_version`, both under `auth.mcp_oauth.refresh`. The update happens in place.

```terraform
# Inside auth.mcp_oauth.refresh
refresh_token_wo         = "new_example_refresh_token"
refresh_token_wo_version = 2 # was 1
```